**Q: I'm setting up our team's playbook for the Commercial Counsel plugin and wrote one line for liability caps. How much detail does the SaaS review want there?**

It wants four positions. The saas-msa-review skill in Anthropic's claude-for-legal repository expects the practice profile, which records the team's playbook, to cover the direct cap as a multiple of fees; indirect damages (excluded, capped or uncapped); the carveout list, meaning what is acceptable above the cap; and the cap base definition that the team will accept. If the playbook has only one "standard position" field, the skill tells Claude to note: "Your playbook has a single cap position — consider splitting into direct/indirect/carveouts/base for more precise review."